**How to propose a payment run, following the ap-processor skill**

The ap-processor skill in Anthropic's Small Business plugin handles vendor bills. A payment run is a batch of bills paid together, and these steps follow the skill's instructions to Claude for proposing one.

**1. Leave illegible totals blank.** An extracted total flows into the coded entry, the payment run and the cash forecast. The skill reasons that a confident wrong number is worse than a blank, since nobody checks a figure that looks fine. Claude is told to report the total as unreadable, say which fields are clear, and ask the owner for the figure or a better photo.

**2. Check recurring bills.** Recurrence reveals the account code but not whether this month's amount is right. Claude is to code the bill automatically, include it in the proposal rather than auto-pay it, and flag any change. The skill's example is an insurance bill that rose from USD 1,410 to USD 1,690, up 20%. Owners often have not agreed to such an increase.

**3. Stage as unpaid, then ask about payment separately.** Approval to file bills is not approval to move money, and the skill says one mistake here ends the trust that makes the rest of the plugin useful. Its model message reads:

```
19 bills staged in QuickBooks, USD 41,208, all as unpaid.
Separately: 11 of them are due or discountable this week, USD 22,140.
Want me to build that payment run?
```

**4. List what was held back.** A held bill still has a vendor waiting, and silence turns a careful exclusion into a late payment. Each one gets a reason, a note on lateness, and a note on whether the vendor is needed:

```
Held 3: Johnstone (billed 12, received 8), Grainger (no receiving record),
Watsco (total unreadable). None of these are late yet. Two need the vendor.
```